Two reviewers disagree over whether a small syntax change harms anyone, and the author cannot see the problem from the diff alone. For cases like this, REVIEW.md in anthropics/terraform-provider-anthropic, the repository of the Anthropic Terraform provider, tells the reviewer to add to the breaking-change finding the smallest configuration written against the base branch that shows the break. This is asked for when the break is not obvious. The base matters because the review rules treat the base branch as released, so the example stands for what users already wrote. Suppose a pull request turns an attribute into a block. The reviewer would show a minimal configuration using the base's form:

```hcl
x = {}
```

and explain that the head expects `x {}`, so the existing configuration is no longer valid.